**Q: New to prompt caching. I put a tiny status line that updates every request at the top of my system prompt. It's about 25 tokens, so it can't hurt much?**

It can wipe out caching completely. The cache reuses an unchanged prefix of the prompt, and text that changes at the very front leaves nothing to reuse. Anthropic ran a 20-issue triage job on Claude Sonnet 5 with the 5-minute cache and a 25-token status line at the start of the system prompt. No tokens were read from the cache, and a run averaged $4.24 USD, ranging from $4.12 to $4.47 USD over three runs. That is higher than the bill for the same job with caching turned off. The line's position matters here, not its length.